**Seeing and adding group members from a script**

Priya runs onboarding at a design agency. Every Monday she compares a spreadsheet of new hires with the people already in her organization's "Designers" access group, then adds the missing names by hand. She wants a TypeScript script to do both steps.

The Anthropic TypeScript SDK covers this in its beta organization API, under RBAC (role-based access control) groups. `client.beta.organization.rbacGroups.members.list` sends GET /v1/organizations/rbac_groups/{rbac_group_id}/members and returns a `BetaRBACGroupMembersPageCursor`. `members.add` sends a POST to that same path and returns a `BetaRBACGroupMember`. Each call takes the group ID first and a parameters object second.

```ts
const members = await client.beta.organization.rbacGroups.members.list(rbacGroupID, { ...params });
const added = await client.beta.organization.rbacGroups.members.add(rbacGroupID, { ...params });
```

In this code, `client` is the SDK client and `params` stands for each request's own parameters.